"What do you notice? What do you wonder?" is what a K–2 teacher asks after showing or doing a phenomenon and withholding the explanation. The students' observations and questions are recorded, and a simply worded driving question goes up. Hands-on work comes next, with children observing, sorting, measuring or building, and drawings with simple labels take the place of fill-in-the-blank worksheets. These are the Launch Phenomenon and Investigation phases of the K–2 science structure in the `k12-lesson-plan-creation` skill (anthropics/k12-teacher-skills).